The default communication style of Claude's latest models has three traits relative to previous models. It is more direct and grounded, so progress reports rest on facts and skip self-congratulation. It is more conversational, reading as slightly more fluent and colloquial and less machine-like. It is less verbose, which means a detailed summary might be left out for efficiency unless the prompt asks for one. Individual models can depart from this pattern: Claude Opus 5, for instance, can give long user-facing responses by default.